TLS interception is what decides the length of the forward proxy procedure for an MCP tunnel in Claude Enterprise. With a network forward proxy that leaves TLS alone, the procedure is short. You give the tunnel stack the forward proxy's address, you configure the forward proxy itself, and you carry on with the deployment. Nothing beyond those actions is called for in that case.